A homebrewing assistant sends six distinct chunks of text with every question: tool definitions, brewing rules, a hop catalog, a yeast chart, saved recipes and the chat so far. The developer would like each chunk reused separately, but fears a fee for every marker added.

Prompt caching on the Claude Messages API handles this reuse through cache breakpoints, each one a `cache_control` parameter placed on a content block. One prompt can define up to 4 of them, so six separate markers won't fit, and some chunks must share a breakpoint.

The fee worry is unfounded, because breakpoints are free. One or four, the count has no effect on pricing. Charges come from three things only: content written to the cache (25 percent above base input for the 5-minute lifetime), content read from it (a fraction of base input that varies by model) and ordinary uncached input tokens.